A skeptical engineering director at a game studio wonders whether advice on securing AI coding agents comes from anyone who actually depends on them day to day. Anthropic addresses this on the page for its webinar "How Anthropic secures its agents," scheduled for January 20, 2027. It describes its own engineering as a place "where Claude writes most of the code we merge." In other words, Anthropic says that Claude writes the majority of the code merged in its engineering work. The webinar, with John Lopus and Liam Plambeck, was to show how Anthropic applies its assumption that any single layer can fail in that setting as well as in its products. The director can read the advice as coming from a company that, by its own account, relies on Claude for most merged code.